**Q: Discovery's done and I have the authorization server metadata. How does the SEP-985 flow get from there to real MCP calls?**

Three steps remain in the sequence from Model Context Protocol (MCP) proposal SEP-985 (2025-07-16). First, the client and the authorization server carry out the OAuth 2.1 authorization flow. Next, the client sends a token request to the authorization server and receives an access token. Finally, it sends its MCP request to the MCP server with that access token and gets an MCP response, and communication continues with the valid token. The token comes from the authorization server; the MCP server is the resource server that receives it. SEP-985 is Final and preserved as history, so the current MCP specification and changelog are what to implement against.